**I'm curious about the plumbing. Why does Claude Platform on AWS care about something called "outbound web identity federation"? I never call STS in my code.**

You don't call it, but the gateway does. When you use Claude Platform on AWS, its gateway calls `sts:GetWebIdentityToken` server-side to mint a JWT (a JSON Web Token), then forwards that token to Anthropic, which operates the platform.

Outbound web identity federation is the AWS STS capability behind that call. Every AWS account has it disabled by default, so it has to be enabled once for each account you use:

```bash
aws iam enable-outbound-web-identity-federation
```

The setting belongs to the account, so a second AWS account needs its own enablement.